**How do I know whether a run through the initiating-coverage skill counts as a success?**

The initiating-coverage skill, Anthropic's equity research workflow in the financial-services GitHub repository, is meant for first-time comprehensive coverage of a company, and it lists six success criteria. A successful initiation report workflow should:

1. Complete all 5 tasks in order.
2. Pass all input verifications, meaning the prerequisite checks made before a task starts.
3. Meet all quality standards.
4. Produce all required deliverables.
5. Have numbers that cross-check between outputs.
6. End with a final report that is publication-ready.

The skill describes its target output quality as "Institutional (JPMorgan/Goldman/Morgan Stanley level)".